**I thought the spend number in Claude for Government tenant analytics was what we get billed. It doesn't match our invoice. What's going on?**

That figure is an estimate, not your invoice. On the tenant admin portal's **Analytics** page (beta), **Estimated spend** covers usage on self-managed tiers only, and it's calculated before any discount in your agreement.

Requests and tokens have a wider scope: they cover usage on both Anthropic-managed and self-managed tiers. An organization that runs on both kinds of tier therefore has all of its requests and tokens counted, while only the self-managed part contributes to estimated spend. Keep that difference in mind before you divide spend by requests.